`prober.diagnoseAudio` is the Zoom Probe SDK call that the Zoom plugin's Diagnostic Page Pattern example uses to test audio, with `prober` being its `Prober` instance. It receives three arguments. The microphone settings, built from `micId`, come first. The speaker settings, built from `speakerId`, come second, and the number 5000 is third. Both settings objects set `video` to `false`.

```javascript
const audioResult = await prober.diagnoseAudio(
  { audio: { deviceId: micId }, video: false },
  { audio: { deviceId: speakerId }, video: false },
  5000
);
```